**No code restore** is a marker that can appear on a message in the Claude Code rewind menu, which `/rewind` opens. It can show up on a message you typed while Claude was still working, and it means that the message has no checkpoint of its own. A checkpoint is a restore point for the files Claude edits, created by each prompt that starts a turn.